A grant writer at a nonprofit deletes the line about using Claude from her proposal, then restores it, then deletes it again. She fears that readers will think less of the work if they know.

In most cases the opposite is true, provided the disclosure is specific. An AI diligence statement, which describes AI's role and affirms the author's responsibility, shows three things when it is detailed: that she was thoughtful about her process, that she verified the output, and that she is confident enough in the result to say exactly how it was made. Trust erodes when disclosure is vague or missing, especially if someone uncovers the AI involvement later. So she should keep the note and sharpen it, replacing "AI contributed to this work" with the tasks Claude handled, what she checked, and what she rewrote.